A workload identity provider, the Google Cloud resource that accepts Claude's identity tokens, can be connected in Claude Tag more than once. One connection might act as a service account while another acts as the federated identity with no service account. There is one condition: no two Google Cloud connections in the same access bundle may share a host under **Allowed hosts**.